Research posters, grant applications, publications, patient material, internal workflows, meetings and presentations all call for scientific figures, and BioRender has professionally designed templates for each of these purposes. Alongside them are regularly updated visual assets curated by medical illustrators. Claude can search this material for a user once the BioRender connector is set up and the user has logged in with an active BioRender account.